**Network paths as working directories in Claude Code**

A network path, such as the UNC share `\\server\share`, can't be added as a working directory in Claude Code v2.1.257 and later. Claude Code refuses the path without looking it up. The lookup is the risky step: it can contact the host the path names, and on Windows that contact can send your credentials to the host. Skipping the lookup avoids making that contact.